An open request delays cleanup when uvicorn serves a Python webhook handler for self-hosted Claude Managed Agents workers (beta). On SIGTERM, uvicorn first allows such requests to complete, and only afterward runs the ASGI lifespan shutdown, which in FastAPI is whatever follows `yield`. If the handler awaits its task-canceling `shutdown()` there, that function waits too:

```python
async def shutdown() -> None:
    for task in inflight:
        task.cancel()
    await asyncio.gather(*inflight, return_exceptions=True)
```

The uvicorn option that caps the delay is `--timeout-graceful-shutdown`.